**Four assumptions to drop before saving Claude Managed Agents session files in Java**

*"The filename in the listing makes a good local path."* `entry.filename()` was chosen by the agent or by whoever uploaded the file, so your program did not decide it. Write to `outDir.resolve(entry.id())` and print the filename beside the ID for people to read.

*"Every entry is something to fetch."* A session's file listing includes the files you mounted. Skip entries for which `entry.downloadable().orElse(false)` is false.

*"All the file calls hang off `client.beta().files()`."* In the Anthropic Java SDK that namespace has `upload` and `list`. The `download` call is on `client.files()`, and resource `add`, `list` and `delete` are on `client.beta().sessions().resources()`.

*"Idle means the list is final."* Output files can take a few seconds to show up after the session goes idle.

The complete pattern creates a folder named for the session, lists with the session scope and the `managed-agents-2026-04-01` beta, pages through the results, filters, and stores each download under its file ID:

```java
var outDir = Files.createDirectories(Path.of("session_files", session.id()));
var page = client.beta().files().list(FileListParams.builder()
    .scopeId(session.id())
    .addBeta("managed-agents-2026-04-01")
    .build());
for (var entry : page.autoPager()) {
    if (!entry.downloadable().orElse(false)) continue;
    try (var download = client.files().download(entry.id())) {
        Files.copy(download.body(), outDir.resolve(entry.id()), StandardCopyOption.REPLACE_EXISTING);
    }
    System.out.println(entry.id() + " " + entry.filename());
}
```

The last line inside the loop prints each ID with its filename, which shows which ID-named file in `session_files` corresponds to which original name.